Under adaptive thinking, Claude makes two decisions for every request it receives through Claude Platform: whether to reason before answering, and how long to keep reasoning. The developer sets no token budget for this. A hard request gets the reasoning it needs, and a routine one stays fast. Two controls are left to the developer: the effort level and the wording of the prompt.